**If messages stop working once a Claude upload expires, doesn't that prove the file has been wiped?**

No, those are two separate things. With the Claude Files API, you can set `expires_in_seconds` when uploading, and after that time passes, a Messages API request that references the file's `file_id` fails. That failure tells you the file can no longer be used in a message.

It does not make expiry a guaranteed-deletion control. Before relying on expiry for data handling, read "File expiration" in Anthropic's Files API documentation. For everyday coding, the practical consequence is the failing request: check `expires_at` on the object that `client.files.upload()` returns in the Python SDK (0.124.0 or later, no beta header) so that you don't send an ID whose file has already expired.